**Bounding how long Claude Code waits on capacity errors**

With `CLAUDE_CODE_RETRY_WATCHDOG` turned on for an unattended session, a Claude Code API request has no time limit by default on waiting through `429` and `529` capacity errors. A per-request ceiling can be added in v2.1.295 and later. For 30 minutes, assign `1800000` to `CLAUDE_CODE_RETRY_WATCHDOG_MAX_WAIT_MS`. The unit is milliseconds, written as a positive whole number using plain digits. Once the allowance is spent, the request ends at the following capacity error.